NVIDIA OpenShell, the agent runtime used in a Claude Managed Agents demo, runs on two kinds of host according to the OpenShell README in anthropics/claude-quickstarts. One is Linux 6.2 or later with Landlock enabled, Landlock being the kernel feature that enforces file path rules. The other is an Apple silicon Mac, where OpenShell works through Docker Desktop with host networking turned on and Enhanced Container Isolation turned off.